Niko Grupen, Head of Applied AI at the legal AI company Harvey, commented on Claude's long-context performance in Anthropic's case study. "The ability to effectively reason over a maximally-utilized context window remains a significant challenge, and Claude performs really well at upper token thresholds," he said, without naming a model version. The context window is the text a model can take in at once, and filling it matters for legal work involving extensive documents.